A contributor to the Anthropic C# SDK may need to name an environment variable or option, decide what a header means, or set the order of credential precedence. Similar questions arise for client-side policies like the non-streaming `max_tokens`/timeout guard and for helper shapes, for instance aggregation that returns the non-streaming `Message` type. For all such cross-SDK matters the default answer is to match the other SDKs, a rule stated in the CLAUDE.md file of anthropics/anthropic-sdk-csharp.